**Why Claude Code cancelled a recalled command**

You resubmit a shell mode command or `/` command from Claude Code's history, and it stays unsent in the input while a notification names a missing paste. Dropping the paste would change what runs, so the submission is cancelled; the same happens to a prompt that would end up empty. Edit the command or delete the placeholder and submit again. A plain prompt with other text goes through, minus the placeholder. In none of these cases is the literal placeholder string sent. The cause is a `[Pasted text #N]` placeholder whose cached paste file no longer exists.